**Raised the spending cap on a session that had already hit it. Do I get another notification at the new limit?**

Yes. The Claude Managed Agents webhook `session.budget_reached` (beta) fires when a session reaches its budget and pauses. It fires at most once for each budget value you set, and changing the budget arms it again. Say a session has a budget of "500", which is $5 because budget amounts are in cents. It hits that amount, pauses, and sends the event once. No repeats follow while the value stays at "500". Change the budget to "1000" ($10), and the event can fire again when the session reaches the new amount.